Claude Marketplace is the website at claude.com/marketplace/plugins where you can search the full catalog of Claude Code plugins on the web. It shows install counts, and it marks some plugins as **Anthropic verified**. It is an alternative to browsing in the **Discover** tab of `/plugin` inside a Claude Code session.